Shoppers on a gardening store's site often close the advice panel halfway through Claude's answer. The server keeps reading the rest anyway and throws it away, and the developer wants it to quit as soon as the panel closes.

The Anthropic TypeScript SDK offers two ways to cancel a stream created with `client.messages.create({ ..., stream: true })`. One is to `break` from the `for await` loop. The other is to call `stream.controller.abort()`.

```typescript
const client = new Anthropic();

const stream = await client.messages.create({
  max_tokens: 1024,
  messages: [{ role: "user", content: "How do I prune roses?" }],
  model: "claude-opus-5-6",
  stream: true
});
for await (const messageStreamEvent of stream) {
  if (panelClosed()) break;
  console.log(messageStreamEvent.type);
}
```

Here `panelClosed()` is the store's own function. If the close signal is handled elsewhere in the code, that handler can call `stream.controller.abort()` on the same stream object.